An IT director planning her company's tooling sees more and more tasks in Notion being completed by agents. She wants to know where Notion thinks its product is heading, so she can guess what her colleagues will spend their time doing in it.

Anthropic put a version of this question to Notion product manager Eric Liu in a Q&A held after Notion launched External Agents, its feature built on Claude Managed Agents: how would Notion change over the next six months? Liu answered that the interface is becoming more about human beings reviewing the work of agents. He described Notion as "the translation layer to agents." This was his outlook at the time of the interview, and it points the director toward colleagues increasingly checking agent output within Notion.